A colleague asks for help lowering a "first token" number in a Claude API app where the model thinks before it answers. The first step is to look at the timing code or logs and find the event that stops the timer. A timer that stops at any token, including thinking, measures time to first token in the strict sense. One that stops at the first output after thinking measures time to first visible output. Both are commonly abbreviated TTFT.